The relaunch period for Enterprise Admin Console changes gives a Claude Desktop 3P user 24 hours to relaunch when a changed setting needs it. After that time the app requires a restart, and it restarts itself after 2 minutes of inactivity. In Claude Desktop 20.12914.0 or later, the restart can wait up to six hours longer for the user's unfinished work. Administrators can change the 24 hours with the **Configuration relaunch window** setting.